A dependency-upgrade agent runs overnight for a software consultancy on Claude Managed Agents. One of its messages gets flagged, and the developer who opens the record expecting a conversation finds only an identifier. It looks like a truncated file.

Nothing is broken. In Enterprise Frontier Safeguards (beta), flagged messages are reported in a Safety Case, which says where to find each message's Transcript. When a flagged message comes from Claude Managed Agents, its Transcript holds the session's ID in place of the prompt and response.

The developer can take that ID from the Transcript file or get it by reading the message through the Safety Cases API (beta, on select platforms). The ID is the starting point for seeing what the agent did: with a Developer API key that can view sessions in the Safety Case's workspace, list the session's events.